**`x-claude-code-prompt-id`**

`x-claude-code-prompt-id` is a Claude Code gateway hint header holding a random UUID that identifies the user prompt a request serves. All requests serving one prompt share the value, and that includes the turns of any subagents the prompt started. Requests that aren't attributed to a prompt omit the header. A gateway can use it to group a session's requests by prompt. It requires Claude Code v2.1.283 or later, and `CLAUDE_CODE_GATEWAY_HINT_HEADERS=1` on any connection other than a direct one to the Anthropic API.